**Q: We hooked our lab's cluster up to the standalone Claude Science app a while back. I assume that connection carries over when I migrate my projects?**

It does not carry over. Anthropic's December 15, 2026 guidance on moving Claude Science into Claude says that anyone who connected lab machines or clusters to the standalone app needs to set those connections up again. The move page at claude.ai/move-claude-science handles projects, chats, files, and project memory. Reconnecting your cluster is a separate step, so plan on redoing that setup before running jobs on it from Claude.